**`/v1/files` compared with inline PDFs**

`/v1/files`, the Claude Files API, retains files until they are explicitly deleted or reach their configured expiration. It is eligible for neither HIPAA readiness nor zero data retention (Legacy ZDR or the beta Enterprise Frontier Safeguards ZDR). PDF support on `/v1/messages` is rated differently: it qualifies for both ZDR and HIPAA. Its HIPAA eligibility has a condition, however, and applies only to PDFs sent inline through the Messages API. A PDF supplied through the Files API does not receive it.